Cleaning up a project's IAM grants can break Claude Models on Google Cloud (Anthropic managed) if the wrong ones are deleted. The offering no longer works in a project once the role grants of that project's service agent are gone, so don't remove them. That service agent is created when you enable the `claude.googleapis.com` service on the project.